**Who runs our parent organization in Claude, and how do I add a colleague?**

Open the Admin roles page in the parent organization console at admin.claude.com, part of centralized management (beta on Enterprise plans). It lists the people who administer the parent organization. Select "Add admin" to give someone a parent role.

There are two such roles. A parent organization owner can do everything at the parent level, including choosing who holds the owner and admin roles. A parent organization admin can do everything there except choose owners and admins, so granting roles is an owner's job. A parent role doesn't add your colleague to any child organization or let them sign in to one.